**Can I give Anthropic my voice recordings to help improve dictation?**

I dictate prompts in the Claude mobile app all day and would happily contribute my audio if it makes the feature better. Is that possible, and does my plan matter?

**Answer:** It is possible, and the plan does matter. On the Free, Pro, Max, and Ultra plans, you can choose to share your dictation recordings with Anthropic. The recordings help improve both dictation (speech converted to a written prompt in Claude for iOS and Claude for Android) and voice mode (a full spoken conversation with Claude). Sharing is your choice. By default, Anthropic deletes the audio recording after converting your speech to text, and the prompt is saved as text in your chat history.